A furniture retailer's support agent reads the return policy from a store of reference files that the team marked as not writable. In testing, a shell command run by the agent edited the policy file on disk anyway.

This is expected in self-hosted sandboxes for Claude Managed Agents (beta). A memory store attached with `read_only` access is guarded against upload, while its working copy under `/mnt/memory/` can still be modified locally. Commands that the agent runs through the `bash` tool can change it. So can custom tools or MCP servers served from the sandbox, because they run with the permissions of the worker, the process serving the session.

To stop local changes too, the team takes two steps:

1. Disable the `bash` tool for that agent.
2. Give the agent no custom tools or MCP servers that write to the sandbox's filesystem.